**Q: The chief of staff notebook in the Claude Cookbook says subagents go through the Agent tool, yet the final log prints `Using: Task()`. Are these two separate tools?**

They are one tool under two names. The Agent tool, which lets a main agent delegate specialized work to subagents, was named Task before claude-agent-sdk 0.2, and the old name is still accepted. The `Task()` line in the activity log of the notebook's final run is the moment when the chief of staff agent hands work to a subagent.

Elsewhere, the same notebook enables delegation in the Python Claude Agent SDK with the current name:

```python
from claude_agent_sdk import ClaudeAgentOptions

options = ClaudeAgentOptions(
    model="claude-opus-5-5",
    allowed_tools=["Agent"],
    cwd="chief_of_staff_agent",
    setting_sources=["project", "local"],
)
```

Each subagent is defined by a markdown file in `.claude/agents/`.